Finance asks the developer of a firmware-review pipeline what a month would cost after upgrading from Claude Mythos 5.1 to Claude Mythos 5.2, a model available only to organizations verified through Anthropic's verification programs. A typical month uses 100 million input tokens, 20 million output tokens, and 500 million tokens read from the prompt cache.

| Price per million tokens (USD) | Claude Mythos 5.1 | Claude Mythos 5.2 |
| --- | --- | --- |
| Input | $10 | $8 |
| Output | $50 | $40 |
| Prompt cache reads | $0.25 | $0.20 |

For those three items, Claude Mythos 5.1 comes to $1,000 + $1,000 + $125, or $2,125. Claude Mythos 5.2 comes to $800 + $800 + $100, or $1,700.

The cache read prices here belong to these two models, since that price differs by model. The estimate also assumes unchanged token counts, so the developer should re-run the effort sweep and re-baseline cost and latency on `claude-mythos-5-2`.